**Short-lived access tokens and refresh token rotation**

Short-lived access tokens and refresh token rotation are two measures against token theft that the Model Context Protocol (MCP) authorization specification, version 2026-07-28, assigns to authorization servers. They differ in strength. Issuing short-lived access tokens is a SHOULD, intended to reduce the impact of leaked tokens. Rotating refresh tokens is a MUST, and it applies to public clients. The rotation procedure is described in OAuth 2.1 Section 4.3.1, "Token Endpoint Extension".